**Buying time to migrate sandboxes on an older GKE cluster**

Sandboxes from a new install of the latest self-hosted Claude Managed Agents release must be migrated after installation if the GKE cluster is older than 1.36.3-gke.1767000. The migration has a deadline, which is the end of the period in which GKE is kept from upgrading the cluster. Release 0.16.0 needs the same protection for another reason: it belongs on GKE 1.35, and a cluster that moves to a later minor version can't be moved back. In both situations, the tool is holding automatic upgrades.